Two red underlines appear in a TypeScript sports-statistics agent once `@anthropic-ai/sdk` is at 1.0.0, the first version to use Claude API version `2026-10-21`. One marks an import that can't be resolved, and the other marks an option that shortened long tool conversations.

Both belong to client-side compaction, in which the client sent an extra request to summarize the conversation. The `@anthropic-ai/sdk/lib/tools/CompactionControl` module is removed, and `compactionControl` isn't in the tool runner's parameters type, so TypeScript reports it as an unknown property. The option had already thrown an `AnthropicError` in v0.129.0.

Delete the import and the option, then switch to server-side compaction, a beta that summarizes inside the API:

```typescript
const runner = client.beta.messages.toolRunner({
  // ...
  betas: ["compact-2026-01-12"],
  context_management: {
    edits: [{ type: "compact_20260112", trigger: { type: "input_tokens", value: 100_000 } }]
  }
});
```

The trigger `value` can't be below 50,000 tokens.